While preparing lab computers for a programming class, an instructor opens the Git installation folder on Windows and finds two files called `bash.exe`. He needs to point Claude Code's Ralph Loop plugin at one of them and doesn't know which.

The Ralph Loop README says to use `Git/bin/bash.exe` and to avoid `Git/usr/bin/bash.exe`. The first is a wrapper with the proper PATH, while the second is raw MinGW bash without utilities in PATH. The choice comes up in the README's Windows fix for the Stop hook, the bash script that blocks Claude's exit and feeds the same prompt back. That hook can fail when `bash` resolves to WSL bash, so the cached plugin's `hooks/hooks.json` is edited to call the wrapper directly:

```json
"command": "\"C:/Program Files/Git/bin/bash.exe\" ${CLAUDE_PLUGIN_ROOT}/hooks/stop-hook.sh"
```